**Expired key vs. wrong kind of key vs. missing scope: same status on the Access Transparency transparency log?**

No, each gets its own code on these beta Compliance API endpoints:

- `401`: the key is expired, deactivated or invalid.
- `403`: the key doesn't have the required scope, `read:compliance_activities`.
- `404`: the request carried no key, or the key is neither a Compliance Access Key nor a Console Admin API key.

A `404` isn't always about the key, though. A valid key also receives it when it has no log to read or the requested position isn't available.

Whichever endpoint fails, the body is the standard Compliance API JSON error envelope. That includes routes whose successful responses are text or binary, so one JSON error parser covers them all.